**Telling a new session what to do**

After creating a session in Claude Managed Agents, the application hands over the task in a separate step, for example a request to analyze the orders in a mounted CSV. Work begins immediately once that instruction is sent. In Python, the prompt travels as a text block, passed with the session's ID to `client.beta.sessions.events.send` inside an event of type `user.message`:

```python
client.beta.sessions.events.send(
    session.id,
    events=[
        {"type": "user.message", "content": [{"type": "text", "text": ANALYSIS_PROMPT}]},
    ],
)
```